**How do I turn a casual question into an instruction for Claude? Example, please.**

Drop the lead-in, replace the question with a command, and begin on an action verb. The Claude Academy course "Claude with Amazon Bedrock" demonstrates this principle, which it calls being direct, with a request about geothermal energy.

Before: "I was reading about renewable energy and geothermal energy sounds neat. What countries use it?"

After: "Identify three countries that use geothermal energy. Include generation stats for each."

Both sentences in the rewrite are instructions, opening with "Identify" and "Include". The rewrite also specifies how many countries Claude should name and what data to supply for each one.